Three band members are touring in different cities, and their manager, Keiko, needs all of them to sign a contract this week. One carries only a phone, another has a tablet, and the third works from a laptop. Keiko wonders whether signatures collected this way will count. The listing for the Jotform Sign plugin for Claude addresses both concerns. According to that listing, the plugin sends documents for "secure, legally binding e-signatures," and documents can be signed and completed from any device. The claim that the signatures are legally binding is the listing's own. Keiko can prepare the contract in Claude, send it for signature with Jotform Sign, and let each musician complete it on whichever device is at hand.